Remote Control and cloud sessions are two different things in Claude Code, and they differ in where the session runs. A Remote Control session runs directly on your machine and works with your local filesystem, while you view it from claude.ai/code or the Claude mobile app. A cloud session runs on cloud infrastructure instead. Since Remote Control depends on your own hardware, it requires the computer to stay on and the `claude` process to remain alive.